**Ordering a launch checklist on Azure**

A public library system is preparing to launch a catalog search agent on a self-hosted Claude Managed Agents server. Its model gateway checks Microsoft Entra ID tokens, and the gateway's app registration admits only callers that hold a certain app role. The draft checklist starts the server first and grants permissions afterward.

Those two steps should swap. With `inference.credentials.supplier` set to `azure`, the token is issued to the server's own Azure identity, which you set up the same way as for Microsoft Entra ID under the Microsoft Foundry provider. That identity is the one that needs the role. Assign the role to it before you start the server.

An assignment made later does not change the token that the server already holds. It takes effect only when the server gets another token.